Limited clinician bandwidth makes it infeasible to examine adherence and medication practice across a whole heart failure population, even though it is well known that many of these patients can benefit from improved pharmacologic management. That is the view of the Chief Digital and AI Officer at the University of Texas Medical Branch (UTMB), Dr. Peter McCaffrey. He described the heart failure findings produced by Qualified Health's Claude-powered platform at UTMB as an example of AI "actively augmenting the clinical workforce."